# Pre-change checklist: how fast MCP tunnel changes take effect, and whether they reverse

Three changes to an MCP tunnel in Claude Enterprise differ in timing and in reversibility. Go through the matching items before scheduling the work.

## Removing a tunnel (permanent)

- [ ] The tunnel is unused, and the person who runs its tunnel stack takes part.
- [ ] Everyone knows that removal archives the tunnel for good. A later setup run against it returns a 400, and the fix is a new tunnel.
- [ ] If the goal is to get under the limit of 10 tunnels per organization, consider asking the Anthropic account team about the limit instead.

## Revoking a certificate authority, or CA (immediate)

- [ ] No install still uses the CA. Requests on any such install fail at once, and they keep failing until an Owner adds the CA again or you replace it.
- [ ] The revocation is done together with the person who runs the tunnel stack.
- [ ] The reason is recorded. A tunnel allows 2 certificates, and setup reports a 400 with `maximum of 2 non-archived certificates` when a new CA has no room.

## Editing OAuth metadata (delayed)

- [ ] The plan doesn't rely on clearing Claude's saved copy, since you can't clear it. The edit applies when Claude next reads the metadata at a sign-in.
- [ ] The possible delay is understood. With a Tunnel OAuth configuration or split metadata, Claude saves the documents of the MCP server and the authorization server together. After two successful reads, a sign-in refreshes a copy older than 5 minutes. After a failed read of either one, the old copy can stay in use for up to 24 hours, which delays a fix to either document, such as to `resource`.
- [ ] The issuer and endpoints in a Tunnel OAuth configuration are treated separately, because the saved copy doesn't affect them.